Claude's memory is context that persists from one chat to the next. When memory is turned on, Claude takes notes on what the user tells it and brings those notes into later chats. Claude itself decides which details are worth keeping. The note-taking depends on the feature being enabled: memory is on by default on personal plans, but it can be off for a given user, and an institution may have turned it off.